**Release status of citations across clouds**

*Before I add Claude citations to a library that targets several providers, is it equally mature everywhere? And what is its data retention status?*

Citations, the feature that ties Claude's claims to passages in your documents, has stable status on every platform that supports it:

- Claude API
- Amazon Bedrock, including the bedrock-runtime variant
- Claude Platform on AWS
- Claude Models on Google Cloud, both Anthropic managed and Google managed
- Microsoft Foundry

None of these lists it as beta. As for retention, citations is eligible for zero data retention (ZDR). That eligibility has one qualification: restrictions apply to Covered Models, so your library's documentation shouldn't describe it as unconditional.